Document intake in the Claude for Manufacturing `onboarding` skill routes commercial and quality files to specific setup steps. Quotes and estimates go to Steps 9 and 10 for the quote layout, plus labor, burden and margin if stated. NCRs (nonconformance reports), 8Ds, trade memos and RFQ (request for quote) packages go to Step 9 for template structure. Quality manuals and certificates go to Steps 8 and 7 for standards and revisions, certificate expiry and processes. Clause lists, T&Cs and approved supplier lists go to Step 8.